During code review at a lawn-care subscription company, a teammate points at the one-word label "pricing" on the function that the support chat offers to Claude. The function hands back a number, and nothing says whether it is per visit, per month or per season.

The place for that information is the `description` field of the tool definition, which the Anthropic Python SDK sends to Claude in the `tools` list. In Anthropic's car insurance support chatbot, which runs on `claude-opus-5-6`, the `get_quote` description covers two things, what the tool does and what it returns:

```python
"name": "get_quote",
"description": "Calculate the insurance quote based on user input. Returned value is per month premium.",
```

The first sentence names the action, and the second explains that the value is a monthly premium. The lawn-care tool can copy the shape: "Calculate the mowing plan price based on yard size. Returned value is per visit price."